The Claude API, Claude Models on Google Cloud (Anthropic managed), Claude Models on Google Cloud (Google managed) and Microsoft Foundry (hosted on Anthropic) share one model list for progress updates, Claude's short notes between tool calls. Through the Messages API, the feature is in beta for Claude Fable 5.2, Claude Mythos 5.2, Claude Fable 5.1, Claude Mythos 5.1, Claude Fable 5, Claude Opus 5.6, Claude Opus 5.5, Claude Sonnet 5.6 and Claude Sonnet 5.5.